David Humphreys, Chairman and CEO of TAMKO Building Products, gave this advice on AI to other CEOs in an interview with Anthropic: "Commit to it, burn the ships, and don't look back." He recommended putting dedicated people on it, connecting data first, and aiming it at the most important problems. Wins should be celebrated loudly and what works should be shared between teams. He also warned: "Don't automate a bad process; fix the process first."